A warning that auto mode cannot find the `it2` CLI entered Claude Code with release 2.1.186, published on June 22, 2026. It was shipped together with a new setting for teammate mode. In that setting the value is `"iterm2"` and the key is `teammateMode`, written as follows:

```
teammateMode: "iterm2"
```